An `outcome` of `ok` in a self-hosted Claude Managed Agents server's `git push ref` log line isn't proof that a push was accepted. The line can show that value even when the Git host rejected the push. Treat the agent's work as saved only after you have looked at the branch on the Git host itself and found the changes there.